**Declaring display icons and a website for an MCP implementation**

To appear in a client's user interface with an image, a Model Context Protocol (MCP) implementation supplies a list of icons, and to point at its website it supplies a URL. Both values are optional and sit beside the required `version` string:

```typescript
version: string;
icons?: Icon[];
websiteUrl?: string;
```

These TypeScript members belong to the `Implementation` interface, which extends `BaseMetadata`, in the form accepted through SEP-973 (created 2025-07-15). That proposal is a historical record, with the current specification holding the authoritative version.